**Block all desktop extensions**, an Enterprise beta control that needs Claude Desktop 4.29.0 or later, turns off the local MCP server extensions that members install. An Owner, or a member whose custom role has **Owner access**, sets it this way:

1. Go to **Organization settings > Connectors** and turn on the **Limit the desktop extensions that your team can install on their desktop.** toggle, which enables the allowlist.
2. Select **Block all desktop extensions**.
3. In the **Block all desktop extensions?** dialog, select **Block all**.